**Trying to allow all of gov.uk at once**

A grant-finding tool for small charities should search British public-sector sites. Its builder entered `gov.uk`, hoping one line would cover them all, and added a test server's IP address. Both entries were refused.

Claude Managed Agents (beta header `managed-agents-2026-04-01`) requires real domain names in the `allowed_domains` and `blocked_domains` lists of `web_search` and `web_fetch`. The API rejects:

- Bare top-level domains and registry suffixes, such as `com`, `co.uk` and `gov.uk`.
- IP addresses in every form: IPv4, IPv6, bracketed, or numeric shorthand like `127.1`.
- Single-label names, such as `intranet`.
- Domains containing credentials or whitespace.
- Labels that start or end with a hyphen.
- `localhost` and hosts ending in `.localhost`, `.local`, `.internal`, `.localdomain` or `.invalid`.

The builder should list each site's full domain, in the style of `example.co.uk`, and replace the IP address with the site's domain name.